`subject_prefix` and `claims` form the `match` object in this Workload Identity Federation (WIF) rule, created with the Anthropic Python SDK under an `org:admin` OAuth token. Named `gha-deploy`, the rule lets GitHub Actions deploys from the main branch act as the service account in `target`. The remaining arguments pick the issuer, the workspace, the `workspace:developer` scope and a token lifetime of 600 seconds.

```python
client = anthropic.Anthropic()

rule = client.organization.federation.rules.create(
    name="gha-deploy",
    issuer_id="fdis_01ABCDEFabcdef0123456789XY",
    match={
        "subject_prefix": "repo:my-org/my-repo:ref:refs/heads/main",
        "claims": {"repository_owner": "my-org"},
    },
    target={
        "type": "service_account",
        "service_account_id": "svac_01ABCDEFabcdef0123456789XY",
    },
    workspace_id="wrkspc_01JwQvzr7rXLA5AGx3HKfFUJ",
    oauth_scope="workspace:developer",
    token_lifetime_seconds=600,
)
```